Priya runs trust and safety at a tutoring company that builds on Claude. Anthropic flagged a few of her organization's messages and sent them to her team to look over. The team has reached a conclusion, but it exists only in an internal spreadsheet, and Priya wants it recorded with Anthropic.

The Claude API has a beta endpoint for this step, Respond to Review Case. It sends the organization's conclusion on a compliance review case, which is the record of those flagged messages:

```
POST /v1/compliance/review/cases/{case_id}/respond
```

The body carries a `determination` of `"violation"` or `"no_violation"`. Priya should call it only when the team's decision is final, because a response closes the case and a closed case can't be reopened. The call can be made with an Admin API key that has the `write:compliance_review_cases` scope.